**How can I audit deletes in our Claude EFS bucket, and who in our AWS account could tamper with it?**

Turn on CloudTrail data events for the Enterprise Frontier Safeguards (EFS) bucket. Each delete that a role makes is then recorded, and the event names the role and its source identity, the label Anthropic sets to name a session's job. Lifecycle expiry is not in those events, so files that simply age out won't appear there.

As for who: anyone in that AWS account who can create IAM roles, or who has wide S3 and KMS rights, can read transcripts, review files and file metadata, delete files and cut off Anthropic's access. Weigh that before you share the account.